# Four beliefs about rollbacks that cost files

Each claim below concerns self-hosted Claude Managed Agents after a rollback to an older release. Idle cleanup, which several claims mention, deletes a session's `/workspace` files after a set idle period, and operators turn it off for every rollback.

**"Once the old release works, cleanup can go back on."** Two conditions each keep it off. If the deployment runs 0.17.x or earlier, it stays off until you upgrade again. If you recently restored a database backup, it stays off until your usual idle limit, such as 7 days, has passed since the restore.

**"Turning cleanup off pauses the idle timer."** The days with cleanup off are counted as idle time. When the limit is applied again, every session that is already past it can lose its `/workspace` files within minutes. Copy anything you want to keep first.

**"With cleanup off, an upgrade can't delete session data."** On Docker Compose, the next upgrade after a rollback to 0.16.x or earlier deletes the volumes of sessions that were archived, deleted, or lost in a restore. It does so even when idle cleanup is off, so those volumes have to be copied before you upgrade.

**"Files that an agent writes on the old release are stored as usual."** Under Docker Compose, releases 0.16.x and earlier don't mount session volumes, the on-disk volumes that hold session files. A file written to `/workspace` on such a release lasts only until its sandbox stops.